A different grader and the presence of tools are enough to make two scores on the same question set incomparable. Anthropic's chart-reading runs on Claude Managed Agents used Claude Sonnet 4.6 as judge and gave the model tools, so their numbers line up only across Anthropic's own configurations, with run-to-run spreads of up to 10 points. They do not line up with the public leaderboard, nor with the Claude Opus 5.5 system card's results (different grader, `max` effort), even though all of them use Surge AI's 100-question Chartography.